An operations lead at an online shop notices that his browser agent's reading of the product page leaves out the footer links, which sit below the visible area. On another run he wants nothing but buttons and fields he can act on.

Both needs are handled by the `filter` parameter of `read_page`, the browser toolset's tool in the Claude Platform's beta Messages API that returns a page's accessibility tree. Its type, `BetaBrowserReadPageFilter`, accepts `"all"` or `"interactive"`. When `filter` is omitted, the tree includes every visible element. `"interactive"` restricts it to interactive elements only. `"all"` additionally includes off-viewport elements, which covers his footer.

For the footer links:

```json
{ "filter": "all" }
```

For the controls only:

```json
{ "filter": "interactive" }
```